An operations engineer added an "urgent" button to her incident assistant, but pressing it interrupts the whole turn instead of letting slow work carry on. Her app, built on the TypeScript Agent SDK, sends an `SDKUserMessage` with `priority: 'now'` and nothing more. Without `origin: { kind: "human" }`, a `'now'` message makes Claude Code interrupt the turn, and Claude reads the message next.

The fix is to send three things together: `priority: 'now'`, a `uuid` field, and `origin: { kind: "human" }`. On Claude Code v2.1.286 or later, work that can continue then moves to the background, and Claude reads the message in the same turn. That work includes shell commands, subagents and MCP tool calls, and on v2.1.287 or later also WebFetch and WebSearch calls. Otherwise Claude Code still interrupts the turn and Claude reads the message next.